After putting a proxy in front of Vertex AI, a systems administrator at a university assumes the proxy's address is all that the Claude Office add-in needs. He is ready to strip the Google project and OAuth settings from the manifest.

Those settings have to stay. Routing the Vertex AI direct connection through a gateway with `gcp_base_url` changes where requests are sent, but users still sign in with Google and the add-in still builds a Vertex AI request path. These parameters remain required:

- `gcp_project_id`, the Google Cloud project ID
- `google_client_id`
- `google_client_secret`

The parameter `gcp_region` also keeps its job. It holds the Vertex AI region, or `global`, and names the region in the `/locations/<region>/` part of the path that the gateway receives. He adds `gcp_base_url`, for example `https://ai-gateway.example.com/vertex/v1`, alongside the existing values.